`defer_loading` with `cache_control`, and `strict` with a code execution caller, are the two pairings excluded from the Claude API's general rule that tool definition properties can be combined. A tool marked `defer_loading: true`, which stays out of the initial system prompt until tool search loads it, can't also carry a `cache_control` breakpoint. A user-defined tool marked `strict: true` can't have a code execution caller, such as `"code_execution_20260120"`, in its `allowed_callers` array. Other combinations are allowed, provided the tool's type supports each property involved.